**Q: Zoom Meeting SDK on Windows: one interface for pushing video, audio and screen share, right?**

No, there are three. According to the send-raw-data example in the Zoom plugin of anthropics/knowledge-work-plugins, the Zoom Meeting SDK for Windows provides a separate "send" interface for each kind of raw data:

- `IZoomSDKVideoSource` is the virtual camera, which sends video.
- `IZoomSDKVirtualAudioMicEvent` is the virtual microphone, which sends audio.
- `IZoomSDKShareSource` is the virtual share source, which sends a screen share.

Pick the one that matches what you want to put into the meeting. Custom camera frames go through the first, sound through the second, and shared content through the third.